Thariq Shihipar of Anthropic describes, in his July 6, 2026 field guide to Claude Fable 5, how he moves from planning to building. Once he is satisfied with his plan, he makes a new session and passes any planning artifacts into the prompt. He might, for instance, hand over a spec file and a prototype and ask an agent to implement them. By his account, Claude then has a fresh context window along with all the information it compiled during planning.